**Q: We want Claude to take part the same way in every Slack channel. I assume I can store one Claude Tag reply mode on the workspace and be done?**

No. In the beta Claude Tag API only a channel stores a reply mode, so a Slack workspace does not hold one. The reply mode, `BetaClaudeTagReplyMode`, describes how Claude takes part in a Slack channel. Four types exist: `BetaClaudeTagReplyModeAutomatic`, `BetaClaudeTagReplyModeMentionOnly`, `BetaClaudeTagReplyModeAlwaysAwake` and `BetaClaudeTagReplyModeThread`, and more types can be added. Even when settings are read with `include_inherited`, the `reply_mode` field of `BetaClaudeTagSettings` stays null unless the channel itself stores one.